**Q: I'm new to this API and see two similar names, `AnalyticsOfficeMetrics` and `AnalyticsOfficeProductMetrics`. What's the difference?**

Both objects in the Claude organization Analytics API describe Office Agent activity for a single user on a given day, and they differ in scope. `AnalyticsOfficeMetrics` gives that user's Office Agent activity metrics broken out by Office product. `AnalyticsOfficeProductMetrics` gives the user's Office Agent activity metrics within one Office product. Look to the first for the breakdown across Office products, and to the second for the metrics of one particular Office product for the same user and day.